**Testing a server without throwaway scripts**

Marcus has just written his first server to give Claude access to a bike shop's repair records. To see whether a function works, he writes a small script, runs it, reads the printed output and deletes the script. He does this after every change.

His server uses the Model Context Protocol (MCP), the protocol that connects Claude to external services and data sources, so a purpose-made option exists. The built-in MCP Server Inspector is a browser-based interface for testing and debugging an MCP server's functionality.

The sequence is to build the MCP server and its tools with the MCP Python SDK, then test it with the Inspector in a browser. The Claude Academy course "Introduction to Model Context Protocol" follows the same order: learners build a first server, test it with the Inspector, and build the client side afterward.